After its first check, risk detection in self-hosted Claude Managed Agents settles into the daily check. This check reviews two kinds of sessions: those created since the last check and those changed since the last check. It does not repeat the 28-day sweep of the first check. As with every risk detection review, the daily reviews call Claude Haiku 5.5 through the server's inference provider.